The direct path of `cma-dispatcher` (`-claim-mode` set to `direct`, in anthropics/anthropic-cli) creates a CMA session's Sandbox from the template, with the pod's fetch container reading a per-sandbox nonce Secret that the Sandbox owns. The nonce is how the pod proves its identity, and an existing Sandbox is reused only while the dispatcher still holds it. A restarted dispatcher holds no nonces and may not read Secrets back. While such a Sandbox's pod still exists, the handoff of the work item fails and the item redelivers, because that pod may be running a turn.